The Dice integration for Claude lets job seekers search in natural language. A user asks conversationally for what they want, refines the criteria through chat, and then navigates to real job opportunities. Dice's listing in the Claude Marketplace describes this as a way to "skip the complexity of traditional job board filters" and narrow down a job search within Claude.